"Add tag," found under Tags in an open Claude project, attaches a project tag to that project. Project tags are a beta feature on Claude Enterprise plans for reporting spend by cost code. Anyone with "Can edit" access opens the project, clicks "Add tag," selects the tag, and then picks or enters a value such as `CC-1042`. Every user in the organization can see tag names and values, so they shouldn't hold sensitive information.